Picture two services that both keep Claude's web tools on approved hosts: one sends Messages API requests, and the other runs agents in Claude Managed Agents. Only the second has a beta header requirement for its domain lists, and the Messages API service has none listed. The agent service, which sets `allowed_domains` or `blocked_domains` for `web_search` and `web_fetch` on the agent toolset (a Beta capability), needs the feature's single required header: `managed-agents-2026-04-01`.